Running desktop actions concurrently would break sequences where one step sets up the next: typed text goes to whatever the preceding click focused. So when a Claude API response from `computer_toolset_20260801` lists several calls, execute them sequentially in `content` order, even though the shape matches parallel tool use.

```json
[
  { "type": "tool_use", "id": "toolu_01HqCF3nJ4Vzr8sTkPZ2wxYA", "name": "left_click", "toolset_name": "computer", "input": { "coordinate": [640, 60] } },
  { "type": "tool_use", "id": "toolu_01Ppr3sZ3TnE9m6VUu4RyH2K", "name": "type", "toolset_name": "computer", "input": { "text": "pictures of cats" } },
  { "type": "tool_use", "id": "toolu_01Xf5W1sD8Q9aBcJ7kLmN2pQ", "name": "screenshot", "toolset_name": "computer", "input": {} }
]
```

A response of this kind is a batch action.